**Who decides how MCP log output is shown**

How server log messages are surfaced to a person is a decision left to each implementation of the Model Context Protocol (MCP). Any interface pattern that fits the implementation's needs is allowed, because the specification at version `2026-07-28` mandates no specific user interaction model. This freedom applies to the MCP Logging feature, the standardized channel for structured server-to-client log messages, which that protocol version has deprecated.